Anthropic's example effort sweep ran one prompt three times on Claude Opus 5.5 at each level of effort, the Claude API setting for tokens spent on a response. The prompt asked for a recommendation in under 200 words. Output tokens ranged over 468–495 at `low`, 540–569 at `medium`, 450–578 at `high`, 655–722 at `xhigh` and 3,352–6,835 at `max`. Other prompts and models give other counts.